Inference hooks, available to Claude Enterprise organizations, send governed prompts to the organization's AI security server, and that server can do more than block. For real-time transcript archival, it stores each transcript on arrival and always returns `allow`, a push-based alternative to polling the Compliance API. Prompt telemetry measures how the organization uses Claude at the moment of use. A policy engine enforces the organization's own rules before inference, such as model allowlists, project-scoped restrictions or working-hours controls. The archival verdict is:

```json
{"action": "allow"}
```